On her first day, a newly hired programmer at a housing agency is told that her laptop is ready for Claude Code, but nobody gave her a separate password for it.

She signs in with the agency's identity provider. With managed settings in place, Claude Code (early access in Claude for Government) works like this. She runs `claude` in a terminal, sees the **Cloud gateway** screen with the gateway address, and presses **Enter** to connect. A colleague who has used Claude Code on a device before starts the same sign-in with `/login` at the Claude Code prompt.

After she checks and trusts the gateway's certificate fingerprint, Claude Code opens the Claude for Government sign-in page in her default browser and shows a one-time code in the terminal. She signs in, confirms that the code on the page matches the one in the terminal, and approves.